**A password in the argument list**

Wen's token script needs a client secret before the company's broker will issue a token. The quickest route seemed to be listing the secret among the script's arguments in the Claude Desktop on 3P configuration, and he sent that draft to a colleague for review. She rejected it.

The script is a credential helper, the executable that Claude Desktop on 3P runs to get an inference token, and its arguments come from `inferenceCredentialHelperArgs`. Secrets must be kept out of that key for two reasons: the arguments appear in the diagnostic report, and they are visible to other processes on the device.

The helper should fetch any secret itself. Wen moves that step into the script and leaves only non-secret values in the configuration:

```json
{
  "inferenceCredentialHelperArgs": ["--environment", "production"]
}
```